How does a program exchange tool calls with Claude without losing track of them? It needs to detect a pending call, read the request, send an answer, pair that answer with the right request, and report failures. On the Claude API, detection is `stop_reason` checking, the request is a `tool_use` block, and the answer is a `tool_result` block. Pairing is `tool_use_id` matching, and failure reporting is `is_error` signaling. Together, these five pieces make up the Claude tool-use protocol.